A game studio uses self-hosted Claude Managed Agents on Kubernetes to sort player bug reports. The on-call developer is restoring a database backup and has to stop the servers, but she doesn't remember what the server's Deployment is called and is guessing from pod names.

A label lookup gives the exact name. The server Deployment lives in the `cma-server` namespace and carries the label `anthropic.com/role=server`. Store its name in `$server` and print it:

```bash
server=$(kubectl -n cma-server get deployment -l anthropic.com/role=server -o jsonpath='{.items[*].metadata.name}')
echo "$server"
```

Later restore commands reuse the variable, for example `kubectl -n cma-server scale deployment/$server --replicas=0`, which stops the servers before the databases are renamed.

If `echo` shows nothing, the lookup found no name. In that case, check that `kubectl` points to the right cluster before going further.